A freelance developer is about to describe a new agent to Claude and have it produce the configuration, but she is unsure what her description should contain. The AI-Assisted Agent Generation Template in the plugin-dev plugin, a toolkit for building Claude Code plugins in anthropics/claude-plugins-official, gives four tips for writing that request. First, be specific in the request. Second, include triggering preferences, meaning when the agent should activate. Third, mention project context, such as the frameworks in use. Fourth, define output expectations, such as wanting file names and line numbers in the results. Her finished description replaces the placeholder in the generation prompt, which is sent with the agent-creation-system-prompt loaded:

```
Create an agent configuration based on this request: "[YOUR DESCRIPTION]"

Return ONLY the JSON object, no other text.
```

She checks her draft against all four tips before sending it.